Luis is a product manager prototyping an intake assistant for a kitchen remodeling company. He wants the assistant to find out what a customer needs before it proposes anything, and his current build jumps straight to a proposal based on guesses.

One option in the TypeScript Claude Agent SDK addresses this. Among the options passed to `query()`, he can set:

```ts
permissionMode: "plan",
```

`permissionMode: "plan"` nudges Claude to ask before acting. It puts Claude in a requirements-gathering frame where it naturally asks clarifying questions, which is the behavior that Luis wants at intake.

The setting is a nudge. The AskUserQuestion HTML previews demo in anthropics/claude-agent-sdk-demos, a branding assistant that asks questions and then presents a final plan, pairs it with `tools: ["AskUserQuestion"]`, which leaves Claude's clarifying-question tool as the only tool available.